For a newsroom dashboard, Amara wants a Claude Managed Agents session displayed with its main line of work at the top and the spawned ones below it, earliest first. She has started writing a sort function to arrange them.

The beta List Session Threads endpoint (`GET /v1/sessions/{session_id}/threads`) already delivers that order. Its response contains a `data` array of `BetaManagedAgentsSessionThread` objects in which the primary thread comes first, followed by the child threads in the order they were spawned. Amara can render the array as it arrives and delete her sort function.

Next to `data`, the response carries `next_page`, an opaque cursor that is either a string or null. A string means more threads follow, and she fetches them by sending it as the `page` query parameter. Null means the list is complete.